**Q: Can I flip one account-wide switch so that all my Claude Managed Agents sessions let the agent keep working during tool calls?**

The feature you want is async tools, and you turn it on per session. Include the `async_tools` field in the request that creates the session:

```json
{
  "async_tools": {"type": "enabled"}
}
```

That fragment shows only the field to add, next to whatever else your create request already sends. Async tools are in beta on select models, and the request needs the beta header `managed-agents-2026-04-01`.

Because the setting covers only the session that is being created, every session that should use async tools has to carry the field in its own create request.